Devan Seamans, Head of Marketing and Technology at the nonprofit YMCA South Australia, described in a Claude case study what the organization wanted from adopting AI. "We needed a way to multiply output," Seamans said. The stated goal was to reduce the time spent on repeatable, structured work so that the team could focus on strategy and relationships.